**Edits and omissions that break returned thinking**

Suppose a conversation with Claude Sonnet 5.6, a model with preserved thinking, holds three thinking blocks. A developer who drops the middle block or moves it elsewhere sends a request that no longer passes validation. The same happens if the developer rewords the `system` prompt, alters `tools`, or edits a message that came before an existing block. On Claude Platform, each of these actions causes a failure of the prefix check.